**How to maintain plugin marketplaces in Claude Code (2.1.152 and 2.1.153)**

A plugin marketplace is a source from which Claude Code installs plugins. These steps use options that were released on May 27 and 28, 2026.

**Avoid Git LFS downloads.** If the marketplace repository stores files in Git LFS and you do not want them fetched, use the `skipLfs` option on the marketplace source. Claude Code 2.1.153 (May 28, 2026) added it for sources of type `github` and `git`, and it skipped LFS downloads both during clone and during update.

**Remove a marketplace at a chosen scope.** Version 2.1.152 (May 27, 2026) taught `claude plugin marketplace remove` to accept `--scope`, with the values `user`, `project` and `local`. The option was added for symmetry with `marketplace add`, `install` and `uninstall`. With `<name>` standing for the marketplace, a project-level removal reads:

```bash
claude plugin marketplace remove <name> --scope project
```

**Decide which marketplaces feed suggestions.** This step belongs to admins, because it uses a managed setting. `pluginSuggestionMarketplaces`, introduced in 2.1.152, held an allowlist of organization marketplaces whose plugins may be suggested through context-aware tips.

**Pick up new skills without restarting.** After skills are added to a skill directory, run the command that 2.1.152 introduced for re-scanning those directories in the running session:

```text
/reload-skills
```

When a `SessionStart` hook is what installs the skills, have the hook return `reloadSkills: true`. The same release added that return value so that the hook's skills became available in the session it had just started.